After a merger, two regional grocery chains still use different systems to log employees in to their work software. The integration lead wonders whether both must move to one login system before the combined company can manage Claude from one place.

Under Claude's centralized management, a company can connect more than one identity provider, meaning the system that handles employee sign-in. Anthropic announced the feature in beta on November 5, 2026.

Single sign-on and directory sync (SCIM) are managed in the admin console at admin.claude.com. That console belongs to the parent organization, which represents the company across its Claude Enterprise and Claude Platform organizations. The integration lead should check the setup guide before planning around this, because not every parent organization or organization was eligible when the beta launched.